**Q: I wrote a custom HTTP handler for the Anthropic C# SDK that expects the request body to be `StringContent`. After updating, it isn't anymore. Did the payload format change?**

The payload did not change, only the .NET type that carries it. Version 13.10.0 (2026-11-17) switched the request body that custom HTTP handlers see from `StringContent` to `ByteArrayContent`, in order to allocate less memory for each JSON request. That switch left the bytes and the headers the same, so the part to update is any handler code that depends on the `StringContent` type.

A separate change in the same release does affect the bytes: many request bodies stopped escaping most non-ASCII text as `\uXXXX`, so your handler may now see non-ASCII UTF-8.